`chmod 600` is the permission that makes a file like `.claude/my-plugin.local.md` readable by the user alone, and that is how a Claude Code plugin's settings file should be set. Two further rules accompany it: the file stays out of git commits, and it is not passed around between different users. All three requirements are stated by the plugin-settings skill, one of the skills in the plugin-dev plugin of anthropics/claude-plugins-official.